**A long PDF and an oversized log arrive together**

Before adding a user's long document and a bulky log output to `messages`, an application should count the document's tokens and cut the log to the length it can afford to keep. Doing either after the content has been sent would rewrite an earlier turn, and on Claude API models with preserved thinking (Opus 5.5+, for instance) that invalidates each `thinking` block after the change. Images follow the same timing for downscaling. The practice is called sizing at ingestion.